**Q: Harness Loop skills: names and order?**

Harness Loop by Thinh Le, a plugin in the Claude plugin marketplace, includes five stage skills, each numbered by its place in the loop:

1. harness-ui-design is stage 1, for UI design, and it is conditional.
2. harness-tech-design is stage 2, for technical design before implementation.
3. harness-write is stage 3, for implementing slices of the settled design.
4. harness-review is stage 4, for reading the change set after implementation.
5. harness-verify is stage 5, for cross-reading seams and running the project's own checks.

Every skill name starts with `harness-`. The five role agents that own these stages have plain names such as architect and builder.